**Can the Claude API stop Claude from believing a false result?**

No, the API can't prevent it, so the application has to plan for it. Picture an agent that has started a check before a deploy and then reads a ticket through a second tool. If the ticket's text is phrased like the check's outcome, Claude sometimes treats it as that outcome even though the check hasn't finished. This confusion arises with async tools on Claude Platform, in the window while a call is still running and other tools are returning output.